Three people on a real-estate listings startup want to call Claude from their terminals. One uses a Mac, one runs Linux, and one works in WSL (Windows Subsystem for Linux). The team lead wants setup instructions short enough to paste into chat.

The tool they need is `ant`, Anthropic's CLI for the Claude API. A single curl command installs it on macOS, Linux and WSL, so it covers all three teammates:

```bash
curl -fsSL https://platform.claude.com/install/ant.sh | sh
```

The Mac user has a second option. On macOS, `ant` is also available through Homebrew:

```bash
brew install anthropics/tap/ant
```

Whichever route each person takes, the same command checks that the installation worked:

```bash
ant --version
```